KnowBe4, an early access customer of Claude Managed Agents for Amazon Bedrock, said that Amazon Bedrock operates the agent loop while its agents' tools stay in its own AWS account, all with the IAM, VPC and audit controls it already uses. The company added: "In early testing, we saw measurable improvements to our software factory without building the orchestration ourselves."